A consultant is estimating how much manual review a client will need after automated link-finding between people and organizations. He asks what share of links a worked example from Anthropic found, and how far he can lean on those figures.

The knowledge graph evaluation in the claude-cookbooks repository lists a baseline for relation extraction. With `claude-haiku-4-5` and the extraction prompt from the guide, it recorded precision of 0.70–0.85, recall of 0.55–0.70 and F1 of 0.60–0.75 against its hand-labeled gold set.

The README describes these ranges as indicative, since actual scores vary from run to run due to model non-determinism. The scoring also ignores predicate wording, so the recall figure is an upper bound. The numbers apply to `claude-haiku-4-5`; the script now defaults to `claude-haiku-5-5`, and re-running it refreshes them.